At a marketing agency, some staff have switched on the setting that brings Claude's chat and its Cowork sessions together. Daniel, who maintains the agency's plugins, wants to see how one plugin was used by people working that way.

The Claude organization Analytics API has a dedicated object for this case. `AnalyticsPluginChatCoworkUnifiedMetrics` records a plugin's use in Cowork sessions while members had Chat and Cowork unified turned on. Two conditions define it: the use took place in Cowork sessions, and it was recorded while the unified setting was on.

Although the object's name includes "Chat", its description covers Cowork sessions, so Daniel should label the figures that way in his report. A separate object, `AnalyticsPluginCoworkMetrics`, holds Cowork activity metrics for a single plugin on a given day.